A maintainer named Rosa is reviewing a change to the finance assistant chat app in Anthropic's claude-quickstarts repository, under `managed-agents/copilot-kit-ag-ui`. The contributor says the types all check, and Rosa wants to know whether that shows the change works.

The demo answers this in a Claude Code skill, a file of instructions for Claude, named `verify` and stored at `.claude/skills/verify/SKILL.md` in the demo's directory. Its description reads: "Build and drive the copilot-kit-ag-ui demo to verify changes end-to-end." The skill tells Claude to build and drive the real server, and it states that `npm run typecheck` "is CI's job, not evidence."

By that standard, the passing type check is not Rosa's proof. The evidence comes from running the server and probing it, either with stub IDs or, with real credentials, by holding a live conversation in the web app.